After years of working with patient samples, a bioinformatician runs her usual single-cell RNA-seq check on a mouse dataset. Every cell reports zero percent of reads from mitochondria, which she knows cannot be right.

Gene naming is the place to look. The scverse QC guidelines in the single-cell-rna-qc skill, from Anthropic's bio-research plugin, identify mitochondrial genes by a prefix that differs by species. Human mitochondrial genes start with uppercase 'MT-', as in MT-ND1 and MT-CO1. Mouse mitochondrial genes start with lowercase 'mt-', as in mt-Nd1 and mt-Co1. Her check searches for 'MT-' with exact case, so it matches none of the mouse genes. Switching the prefix to 'mt-' selects them and lets her compute mitochondrial content, the percentage of each cell's counts from those genes, which the guidelines use as a sign of stressed, apoptotic or lysed cells.